The vendor-agreement-review skill is a file at `commercial-legal/skills/vendor-agreement-review/SKILL.md` in Anthropic's GitHub repository anthropics/claude-for-legal. It belongs to the commercial-legal plugin, titled Commercial Counsel, which covers in-house commercial contracts workflows. The skill reviews an inbound vendor agreement against the team's playbook, the record of the contract positions that team takes. It flags terms that deviate, assesses their risk, generates specific redline language (proposed edits to the contract text) and routes the agreement to the right approver.